Dividing character counts by four was the home-made trick inside a town council's minutes tool. The code guessed how large each meeting transcript was, subtracted that from the model's capacity, and asked Claude for the remainder.

The Claude Messages API makes the guess unnecessary. The context window is the room that input and output share, and a response that fills it ends with a `stop_reason` of `model_context_window_exceeded`. The developer requests a large `max_tokens` and checks that field afterward. In Python, with `transcript` holding the prompt:

```python
response = client.beta.messages.create(
    model="claude-opus-5-6",
    messages=[{"role": "user", "content": transcript}],
    max_tokens=20000,
)
if response.stop_reason == "model_context_window_exceeded":
    print("Maximum possible output for this input size")
```

Such a response is truncated and should be treated that way. Above about 21k for `max_tokens`, the Python SDK requires streaming. A request that enables Resumable Messages (beta) follows that feature's steps for this stop reason instead.